The alts-brief skill, part of Anthropic's Claude for Financial Advisors plugin, sets a rule for filling schema fields when Claude reads a platform inline (itself, not through a subagent) and that platform answers in prose. A field is filled only from a figure the platform labels as that field. Where the platform does not hold a field, Claude is told to quote the platform's own words, and it must never turn those words into a figure.